The teaser skill in the Investment Banking plugin of Anthropic's anthropics/financial-services repository includes two process rules for an anonymous sell-side teaser. The client and legal should always review the teaser before distribution. The skill also says to track who receives the teaser, because that list of recipients becomes the outreach log for the sale process.